`anthropic.Timeout` is the object that gives granular timeout control in the Anthropic Python SDK for the Claude API. It is passed as the client's `timeout` argument in place of a single float. The example gives it a positional value of `60.0` along with separate keyword values for `read`, `write` and `connect`.

```python
import anthropic

client = anthropic.Anthropic(
    timeout=anthropic.Timeout(60.0, read=5.0, write=10.0, connect=2.0),
)
```